**A conversation before a demo**

Two developers are preparing a demo of a tool that uses Sign in with Claude, the beta feature for signing in with a Claude account. Their OAuth app is new, so it's in testing and admits only its listed test users.

**Priya:** Our logs show `access_denied` for Marc. I added him to **Test users** this morning.

**Tom:** That's what the app gets when someone who isn't on the list returns to it. He would have seen a notice that the app is in testing. What did you type?

**Priya:** `Marc+demo@example.com`. His Claude account is `marc@example.com`.

**Tom:** The capital M is harmless, because case isn't compared. The `+demo` part is the trouble. It makes a separate address, and the entry must match the account exactly.

**Priya:** I'll fix it. Could we submit the app for review and stop maintaining the list?

**Tom:** Not from the Claude Console. Our default workspace is in the EU, and in that case the Console can't send an app or a change for review. We'd contact Anthropic support. Who needs to use the tool?

**Priya:** Only members of our Console organization.

**Tom:** Then no review is needed to go live. Select our organization under **Who can link** on the **Settings** tab and save, and the status reads **Active**. Members can also sign in while a change is being reviewed. Nobody outside can get in, and opening the app up later can stop members from signing in until Anthropic approves it.